**I've pulled `GET /v1/organizations/analytics/usage` and `/cost`, grouped every way I could. Measured beats estimated, so I can skip opening the repo, correct?**

No, open it anyway. The Usage and Cost Analytics API is the preferred way to measure Claude API spend, and it gives you real figures for cache hit rate, batch share and the input/output balance. It can't show structural facts about how requests are built. A row of `uncached_input_tokens` won't say that a timestamp is interpolated into the system prompt, that a manual is inlined on every call, or that each request carries tools it doesn't need. Those facts live in the request-building code, so a cost profile reads that code even with full reports available.